"How was this model tested before release?" The owner of a bicycle repair shop puts that question to the freelancer who built the shop's booking chatbot on Claude Opus 5.5. So far the freelancer has answered from forum threads and secondhand summaries, and he wants something firsthand to read.

Anthropic's system card for Claude Opus 5.5 is the document that fits. It records the safety evaluations for the model and the deployment decisions made about it, which is the ground the owner's question covers. It is published on Anthropic's main website:

https://www.anthropic.com/claude-opus-5-5-system-card

The freelancer can read it there and send the owner the same link. This card concerns Claude Opus 5.5, released September 22, 2026 and called as `claude-opus-5-5` on the Claude API. That model now has legacy status, and Anthropic suggests considering a migration to Claude Opus 5.6.